**Unlocking tools step by step in an agent loop**

Consider an agent that gains a refund tool only after it has found the order. Its `tools` list changes during the run, which conflicts with the message thread (beta) that Anthropic's beta tool runner uses by default where the SDK release and platform support it. One solution starts a second runner on a fresh thread at the moment of change; carried-over `thinking` and `redacted_thinking` blocks can then cause a 400 on Claude Sonnet 5.6 and other models. The other disables threading at creation: `thread=False` for Python's `tool_runner`, or in TypeScript:

```typescript
toolRunner({ ..., thread: false })
```